**Writing one error handler for Claude traffic across several clouds. Where does a bad user profile ID fail, and what does the failure look like?**

Four services check the end customer's user profile ID on every request:

* the Claude API
* Claude Platform on AWS
* Claude Models on Google Cloud (Anthropic managed)
* Microsoft Foundry deployments hosted on Anthropic

A failed check on any of them returns HTTP `400` with error type `invalid_request_error`. The list doesn't include Amazon Bedrock or Claude Models on Google Cloud (Google managed), so look up how those platforms check the ID. Message batches also differ: unless the workspace has a user profile attached, batch creation checks only the ID's format.